Once a team has computer use running with Claude through InvokeModel on Amazon Bedrock (`bedrock-runtime`), it does not need a different model to add browser use, because both toolsets work on the same select models. The team's existing `tools` array holds an entry whose type is `computer_toolset_20260801`. For browser use, the matching entry type is `browser_toolset_20260801`. Neither toolset is offered on every Claude model on this endpoint, so support should be confirmed before switching models.